**Q: Mythos is a hard requirement for us, and so is changing system instructions partway through. Which platforms can I cross off?**

Cross off two: Claude Platform on AWS and Microsoft Foundry (hosted on Azure). Neither lists any Claude Mythos model for mid-conversation system messages, the feature that adds system-level instructions later in a conversation without editing the top-level `system` field. On Claude Platform on AWS the gap applies to the Messages API and Managed Agents alike.

For Messages API calls, Claude Models on Google Cloud (Google managed) and Microsoft Foundry (hosted on Anthropic) list Claude Mythos 5.2, Claude Mythos 5.1 and Claude Mythos 5. Amazon Bedrock (bedrock-runtime) lists Claude Mythos 5.2 and Claude Mythos 5.1, through InvokeModel only and not Converse.